**`reach` reflects the rules at storage time**

The `reach` value of a Plugin version, returned by the Plugins API to Claude Enterprise organizations, is normally computed when the version is stored, using the rules in force then. It may therefore disagree with how identical files would be classified now. An older version can show `null`. It can show `contained` where the same files stored today would get `privileged`, `remote` or `null`. It can also show `privileged` where today's result would be `contained` or `remote`.